**An agent that went quiet after summarizing itself**

Amara maintains a support-ticket agent on Claude Managed Agents, in beta on the Claude API. During one very long session the agent stopped producing replies, and her dashboard filed the incident under failed API calls.

That label is wrong. Among the events returned by `GET /v1/sessions/{session_id}/events` she sees context compaction, the summarizing of context that `agent.thread_context_compacted` events record, followed by a `session.error` event whose `error.type` is `compaction_limit_reached_error`.

This type means the turn stopped because the context was compacted the maximum number of times in a row without the model producing a message or a tool call. The cause is that limit, not a failed request. Amara gives the error its own dashboard category and filters for both event types:

```
GET /v1/sessions/{session_id}/events?types[]=session.error&types[]=agent.thread_context_compacted
```